**How do I tell a brand-new artifact from an update in publish events? And can I see what kind of artifact it is?**

Both answers are on the `claude_artifact_published` activity returned by the Compliance API's `GET /v1/compliance/activities`. The `is_redeploy` field is true when the publish updated an existing artifact and false when the publish created it; the field is optional and can be null, so handle that case. The kind of artifact is in `artifact_type`, a string such as code, html or react. Two identifiers come along as well: `claude_published_artifact_id` identifies the published artifact, and the optional `claude_artifact_version_id` gives the version that this publish recorded as live.